**Telling Skills apart in the Claude API**

Two Skills in the Claude API can share the same `display_name`, because that readable label is not unique. The value that does single out one Skill looks like `skill_01JAbcdefghijklmnopqrstuvw` in the example response to `POST /v1/skills`. Its length and format are not guaranteed to stay as they are and may differ in the future. On the Skill object, this unique identifier is the `id` field.